An engineer listing what a Claude Enterprise MCP tunnel deployment depends on can cross off both the setup token and access to `api.anthropic.com` in one case. The engineer's team creates the certificate authority (CA), and an Owner or Primary Owner adds that CA in claude.ai. The connect token stays on the list, since the tunnel stack needs it regardless of the other two being dropped. This arrangement is what Claude Enterprise calls using your own certificates.